When a company reaches Claude through another business's platform and Anthropic approves that company for a program, the company holds the approval and the platform doesn't. This rule covers Anthropic programs such as the Cyber Verification Program. A platform whose end customers use such a program through it must have user profiles for them, the Claude Platform records that attribute requests to a single customer.